# Gaps in an MCP event stream: what `truncated` means

The Events extension of the Model Context Protocol (SEP-3415, created 2026-10-05, status Final) lets an MCP client subscribe to things that happen in an upstream system. A cursor is an opaque, server-managed string that marks a position in the event stream, and a client supplies its saved cursor to resume delivery.

Sometimes the server cannot start from that position. It then reports `truncated: true`, the only signal in the extension that delivery began later than the supplied cursor and events were skipped. Three situations produce it:

- The cursor is older than the upstream's retention window.
- The floor set by `maxAgeMs`, the optional bound on how far back replay reaches, lies after the cursor.
- The server applied a replay ceiling of its own.

Nothing on the wire says which one occurred. In each case the server moves to a position it can serve, sends that position as a fresh `cursor` together with `truncated: true`, and carries on. Reconnecting or resubscribing is never the client's response.

The client SHOULD save the fresh cursor and SHOULD assume a gap is possible. If the missed events matter, it can read authoritative state again with tools.

Webhook subscriptions have two places to learn of a gap. The subscribe or refresh response can carry the flag, as in `{id, refreshBefore, cursor:<fresh>, truncated:true, ...}`. When the server finds a gap between refreshes, it POSTs a control envelope so that the client need not wait for the next refresh:

```json
{"type":"gap","cursor":"<fresh>"}
```

Event types without replay are the exception. Their `cursor` is always `null`, so no position exists that could have been passed. The server SHOULD send `truncated` as `false`, and clients SHOULD disregard it.